**Auditing Bash and MCP calls from Claude Code in a SIEM**

To audit Bash commands and MCP calls in a SIEM, Claude Code needs telemetry on, an OTLP logs exporter, tool detail, a protocol, an endpoint and an authorization header. Confirm first that the collector is approved for sensitive session content, which tool detail can include. Six variables in the managed-settings `env` block then export events only:

```json
{
  "env": {
    "CLAUDE_CODE_ENABLE_TELEMETRY": "1",
    "OTEL_LOGS_EXPORTER": "otlp",
    "OTEL_LOG_TOOL_DETAILS": "1",
    "OTEL_EXPORTER_OTLP_LOGS_PROTOCOL": "http/protobuf",
    "OTEL_EXPORTER_OTLP_LOGS_ENDPOINT": "https://siem.example.com:4318/v1/logs",
    "OTEL_EXPORTER_OTLP_HEADERS": "Authorization=Bearer your-siem-token"
  }
}
```

Where sessions use the Enterprise Admin Console's collector, forward from there instead.